**Q: If I shift a server from `managedMcpServers` into one of our marketplace plugins in Claude Desktop, do my tool restrictions follow it? And can I stop people from disabling it?**

The restrictions don't follow. The server's `toolPolicy` doesn't move with it into the plugin, so to keep it you have to set tool permissions for the plugin server.

You can only partly stop users from disabling it. With `installationPreference` set to `"required"`, users can't turn off the plugin in the Claude Desktop app. They can still turn it off in their own Claude Code settings. Weigh both changes before you move a managed server into a plugin so that it runs on the host in SSH remote sessions.